**Five roles plus two: the structure of the EFS Terraform file**

Seven IAM roles appear in the Amazon S3 Terraform setup file for Enterprise Frontier Safeguards (EFS), but two resource blocks create them. `aws_iam_role.anthropic` makes the five roles for retained data: ingest, read, maintenance, media-erasure and verify. A second block makes the other two:

```hcl
resource "aws_iam_role" "transcripts_and_review" {
  for_each   = local.transcripts_and_review_roles
  depends_on = [aws_s3_bucket_policy.retention, aws_iam_role.anthropic]

  name        = "anthropic-efs-${local.role_digest}-${each.key}"
```

The resulting names are `anthropic-efs-<role_digest>-transcripts` and `anthropic-efs-<role_digest>-review`. The `depends_on` line ties them to the first block, and a destroy of the five retained-data roles removes these two as well.

The second block has its own trust policy. To assume either role, a caller must belong to Anthropic's AWS account and AWS organization (`aws:PrincipalOrgID`), supply the matching `sts:ExternalId`, and ask for an allowed `sts:SourceIdentity`, the name that states the session's purpose. Its ARN must fit a caller pattern that is specific to the role, and an `ArnNotLike` condition keeps out roles under a path. The statement for `sts:SetSourceIdentity` repeats these conditions but drops the external ID.

The outputs follow the same split. `IngestRoleArn`, `ReadRoleArn`, `MaintenanceRoleArn`, `MediaErasureRoleArn` and `VerifyRoleArn` read from `aws_iam_role.anthropic`. `TranscriptsRoleArn` and `ReviewRoleArn` read from `aws_iam_role.transcripts_and_review`. Four more outputs bring the total to eleven: `BucketName`, `BucketRegion` (the region of both bucket and key), `KeyArn` (the KMS key that encrypts the bucket) and `TemplateVersion` (the file's version).

This published copy is meant for review. The customer runs only the file from the **Connect storage** dialog box.